A platform engineer suspects that an environment key created in the Claude Console was revoked over the weekend. He scans the list of activity types for "environment key" and finds nothing under that name.

The names differ between the two places. What the Claude Console calls an environment key is an environment access token in the Claude Compliance API. Generating one is recorded as `environment_token_minted`, and revoking one as `environment_token_revoked`. He can request both from the activity feed:

```http
GET /v1/compliance/activities?activity_types[]=environment_token_minted&activity_types[]=environment_token_revoked
```

If no revocation shows up, the environment itself may be what changed. The Compliance API records those changes as `environment_created`, `environment_updated`, `environment_archived` and `environment_deleted`, all accepted by the same `activity_types[]` filter. Archiving and deletion are distinct types, so a check for removed environments should include both.